**Six values shared by knowledge document and repository events**

A parser for Claude Security events from the Claude Compliance API (`GET /v1/compliance/activities`) can meet the values "owner", "member", "organization_share", "organization_admin", "organization_capability" and "unspecified" in one field, and it also has to accept null or a missing field. That field is `access_via`. It is defined on the activities for a knowledge document being created, updated, deleted or restored to an earlier version, and on the activities for a repository being added to or removed from a scan project (`claude_security_scan_project_asset_added` and `claude_security_scan_project_asset_removed`).